A public library's book-recommendation kiosk runs on Claude Opus 4.5, and a smaller sibling that writes shelf labels runs on Claude Haiku 4.5. Both give Claude a fixed token allowance for reasoning. Their maintainer heard that such allowances are being replaced and wonders whether to delete them this week.

They should stay. The allowance is `budget_tokens`, part of extended thinking on the Claude API, and these two models have no other thinking mode. Adaptive thinking, which uses `thinking.type` `"adaptive"` and `output_config.effort`, isn't offered on either. In the Python SDK, their requests keep this shape:

```python
thinking={"type": "enabled", "budget_tokens": 10000},
```

The budget comes out only when an application switches to a model with adaptive thinking, such as Claude Sonnet 4.6. The kiosk has a reason to plan that switch: Claude Opus 4.5 is deprecated and has a retirement date.